A freelancer is quoting a fixed monthly fee for a translation agency's document tool. It uses `claude-fable-5-2` with `claude-opus-4-8` as a backup for declined passages, and the draft estimate prices every token at the first model's rates and counts declined attempts as free.

Both assumptions need correcting under the Claude API's server-side refusal fallbacks, the beta `fallbacks` parameter that re-runs a policy-declined request on a fallback model inside the same call. The rescue, meaning the fallback model's run, bills at that model's own rates, here those of `claude-opus-4-8`. Cache repricing is applied automatically. A decline that happens mid-stream, after output has begun, is billed at normal rates.

So a passage declined partway through puts two items in the estimate: the declined attempt at normal rates and the rescue at the fallback's rates. A decline before any output is not covered by these rules; Anthropic's "How refusals are billed" page addresses it.